# Design note: what an Artifact version export does and does not contain

A tool that exports Code Artifacts through Anthropic's Compliance API streams each version from `GET /v1/compliance/apps/code/artifacts/{artifact_id}/versions/{version_id}`, receiving chunks without a `Content-Length`. When the response is a ZIP archive, its index, `files.json`, describes the version's files. The tool has two kinds of gap to account for, and the index reveals only one.

**Gaps that the index records.** An archive may omit some of the version's files, or all of them, while the status remains `200`. The `files` list names what is inside and `omitted_files` names what is not, giving `original_path`, `sha256`, `size_bytes` and `mime_type` for each missing file. The tool must not assume that a `files/` folder exists, because an archive holding no file has none.

Omissions can come from Artifact types. An Artifact type is itself an Artifact, holding files shared by everything made from it, such as the app that displays every Slides deck. Its shared files can be left out when an organization other than the Artifact's owns the type, as Anthropic owns its built-in types, or when the API does not recognize the type's access rules. Any other file that the version points to in another Artifact can be left out too.

**Gaps that the index does not record.** Some Artifacts keep content outside their versions' files, including data saved during use and files uploaded separately from a version. The download excludes it, and neither list shows it. An empty `omitted_files` therefore speaks only for the version's files.

**Sizing.** The two lists together cover at most 21,000 files, none over 32 MiB. The `size_bytes` values in `files` total at most 1 GiB.